Cloning a private GitHub repository for a deployment requires an authorization token, whereas for a public repository the token is optional. The Anthropic Terraform provider accepts it through an argument marked sensitive and write-only, meaning that Terraform keeps it out of state and plan output, a feature available from Terraform 1.11. In the `anthropic_beta_deployment` resource, that argument is `resources.github_repository.authorization_token_wo`.

```terraform
authorization_token_wo = "<github-token>"
```